**We're migrating from Amazon Bedrock to bedrock-runtime. Do we gain or lose any models for continuing paused turns?**

You gain two and lose one. For the Resumable Messages beta, which continues a long response in a later request through a resumption token, Claude Fable 5.2 and Claude Mythos 5.2 appear only on the Amazon Bedrock (bedrock-runtime) list. Claude Mythos 5 appears only on the Amazon Bedrock list, so a workload that resumes Claude Mythos 5 turns would need another model after the move.

On bedrock-runtime the feature works through InvokeModel only, not Converse. Some gaps are the same on both sides: neither offering lists Claude Opus 5.6 or Claude Sonnet 5.6, and neither has Resumable Messages in AWS GovCloud.